The team behind a long-running game master bot for text adventures had set up its Messages API requests to manage old reasoning in the conversation history. Then someone added `thinking={"type": "disabled"}` in the Python code so that Claude Haiku 5.5 narrates with no reasoning first. Now every request fails with a 400 error.

Turning off thinking conflicts with two other Claude Platform features. One is thinking block clearing. The other is the `block_binding` field, which belongs to preserved thinking. Either one returns a 400 error in a request where thinking is off.

The team has two ways forward. It can remove thinking block clearing and `block_binding` from the requests that turn thinking off. Or it can keep them, leave thinking on, and lower effort to get quicker narration.